A software engineer at a hotel group keeps notes and form drafts in memory for each customer engagement. Over a long shift the entries pile up, and she asks at what point a finished one should be dropped.

Cleanup happens in the `onEngagementStatusChange` listener in the Zoom Contact Center web example shipped with the Zoom plugin, a partner-built Claude plugin in anthropics/knowledge-work-plugins. Here `stateByEngagement` is a `Map` of app state keyed by engagement ID:

```javascript
zoomSdk.addEventListener("onEngagementStatusChange", (evt) => {
  const state = evt?.engagementStatus?.state;
  if (state === "end" && currentEngagementId) {
    stateByEngagement.delete(currentEngagementId);
  }
  render(currentEngagementId, state);
});
```

Deletion needs two conditions together: `engagementStatus.state` equals `"end"`, and a current engagement ID is set. The entry removed is the one for `currentEngagementId`. The `render` call sits outside the `if` block, so the app re-renders with the new state on every status change, whether or not anything was deleted.